The `auth login` subcommand of `ant`, the command-line tool for the Claude API, signs you in to Claude Platform by opening your browser.

```bash
ant auth login
```

On your first sign-in you pick a workspace, and before that an organization if your account belongs to several. From then on, both the CLI and the Anthropic SDK pick up these credentials on their own. The exception is when the `ANTHROPIC_API_KEY` environment variable is set.